**Once we delete the External Storage for our EFS bucket, the bucket name, KMS key and IAM roles are free of any link to our org, correct?**

Don't plan on that. With Enterprise Frontier Safeguards (EFS, in beta), once a workspace has used your customer-owned Amazon S3 bucket, you should treat three things as tied to your organization: the bucket name, the KMS key, and the IAM roles.

The trigger is use by a workspace. Keep in mind what the delete covers, too. The External Storage is only Anthropic's record of your bucket and not the bucket itself, so go on regarding that name, key and set of roles as tied to the organization whose workspace used them.